**Someone who registered through Claude last month just clicked the button again. How does my server recognize them?**

*I'm adding Sign in with Claude, and my users table is indexed by email address.*

Match on the `sub` claim. After the sign-in, your back end holds an ID token, a JSON Web Token (JWT) of facts about the user that Anthropic signs. Once you've validated it, look for the account that has its `sub` stored. The email address isn't the lookup key for a returning user. When an account holds that `sub`, you've found the person, and your back end starts its own session for them.

Signing in with Claude is a Beta Service, so its endpoints, parameters and behavior can change during the beta.